**Q: What does the promptable or non-promptable label on a Claude offering actually decide? Is it just paperwork?**

It decides two practical things when you offer Enterprise Frontier Safeguards (EFS) to your own customers, known as end customers. The first is reach: which end customers you can serve with EFS. The second is setup: how many user profiles you need.

A promptable offering, for instance, serves only eligible end customers with EFS and uses one user profile for each, or two for an end customer that serves Claude to its own customers. On Claude Platform, a non-promptable offering can serve all of its end customers, and one user profile can cover everyone except those who must be eligible. The classification is made per offering.